`claims` is the object nested inside `match` in an Anthropic federation rule. For an Azure managed identity calling the Claude API, it holds `oid`, the identity's object ID, and `tid`, the Microsoft Entra tenant ID. `audience` is kept outside it, as a direct child of `match`. With v2.0 tokens, `audience` is the client ID GUID of the audience app registration, copied exactly from `aud` in a decoded token.

```json
"match": {
  "audience": "<APP_ID>",
  "claims": {
    "oid": "9f8e7d6c-1a2b-3c4d-5e6f-...",
    "tid": "<TENANT_ID>"
  }
}
```